**Q: I left Claude Code waiting with "Continue automatically at usage limit", switched accounts in the meantime, and came back to a notice and no progress. Shouldn't it have carried on?**

No, what you saw is the intended behavior. Claude Code 2.1.326 (November 16, 2026) changed "Continue automatically at usage limit" so that it stops with a notice when your login changes or ends during the wait. It sends nothing in that case. Switching accounts changed your login while the session was waiting at the usage limit, so the automatic continuation stopped. A login that ends during the wait has the same effect. If you want the continuation to go ahead, keep the same login in place for the whole wait.